Escape room designers brainstorm puzzle chains with an assistant on `claude-opus-5-6`. By default, Claude Opus 4.5 and later keep all prior thinking blocks (Claude's reasoning from earlier assistant turns), so reasoning about puzzles abandoned long ago still takes up space. The developer wants only the recent reasoning carried forward.

Thinking block clearing (`clear_thinking_20251015`), part of the Claude API's context editing beta, manages context and prompt caching in conversations that carry thinking blocks from earlier turns. This Python request keeps thinking from the last 3 assistant turns, and the turn in progress counts as one of them:

```python
response = client.beta.messages.create(
    model="claude-opus-5-6",
    max_tokens=16000,
    messages=history,
    betas=["context-management-2025-06-27"],
    context_management={
        "edits": [
            {
                "type": "clear_thinking_20251015",
                "keep": {"type": "thinking_turns", "value": 3},
            }
        ]
    },
)
```

Here `history` is the app's full message list. When blocks are cleared, the prompt cache is invalidated at that point.